`custom-connector` is the skill in the claude-for-manufacturing plugin that maps a new system onto the consolidated dataset schema, and the dataset contract gives it three requirements. First, every mapped row carries the columns common to all rows, including `source_system` and `source_ref`. Second, keys map to the pair of columns: the new system's own identifier goes in the verbatim column, and the normalized form comes from the ladder, the documented key-normalization steps. Third, a field with no home in the schema does not go in unless the schema gains it with a version bump.